A sandboxed command in Claude Code can sometimes read a path that appears on the read-deny list. One cause is that filesystem isolation was turned off by setting `sandbox.filesystem.disabled` to `true`, which leaves the list unenforced. Another applies on Linux and WSL2, where your working directory and the paths granted write access stay readable even at or inside a denied path. The list in question is `sandbox.filesystem.denyRead`, and Claude Code builds it by combining entries from all settings scopes loaded for the session.